**`disallowed_tools` / `disallowedTools`**

`disallowed_tools` in the Python Claude Agent SDK, spelled `disallowedTools` in TypeScript, blocks every tool that it lists. The block applies regardless of other settings. It is one of three options that govern whether Claude's tool calls execute; the others are `allowed_tools` / `allowedTools`, which auto-approves tools, and `permission_mode` / `permissionMode`, which sets the amount of human oversight.